**source.zoom.us and blocking**

source.zoom.us may be blocked by some environments and ad blockers, according to a warning in the Zoom plugin's CDN example for the Zoom Video SDK (anthropics/knowledge-work-plugins). The advice is to allowlist the domain or to use a permitted fallback strategy. The warning is an HTML comment placed directly above the script tag, and that tag loads the SDK from `js/zoom-video-sdk.min.js`.

```html
<!-- Some environments/ad blockers may block source.zoom.us. Allowlist or use a permitted fallback strategy. -->
<script src="js/zoom-video-sdk.min.js"></script>
```